**`MessageStream#text` (Anthropic Ruby SDK)**

The `.text` method belongs to `MessageStream`, the object returned by `messages.stream` in the Anthropic Ruby SDK. It iterates over just the text deltas, the pieces of text that arrive in the stream, so each value in the block can be printed directly. Here `anthropic` is the client, and the model is `claude-sonnet-5-6`.

```ruby
stream = anthropic.messages.stream(
  max_tokens: 1024,
  messages: [{role: :user, content: "Say hello there!"}],
  model: :"claude-sonnet-5-6"
)

stream.text.each do |text|
  print(text)
end
puts
```